**What `inline-tools-2026-09-15` turns on**

The `inline-tools-2026-09-15` beta header for the Claude Messages API enables full tool definitions inside mid-conversation system messages. It also covers changes by reference, where a `tool_addition` or `tool_removal` block names a tool already declared in `tools`. A request carrying it therefore has no need for `mid-conversation-tool-changes-2026-07-01` alongside it. Four platforms accept the header: the Claude API, Claude Platform on AWS, Claude Models on Google Cloud (Anthropic managed) and Microsoft Foundry. In the Python SDK, this argument to `client.beta.messages.create` is enough for both kinds of change:

```python
betas=["inline-tools-2026-09-15"]
```